**Surely an agent needs a system prompt and tools before the API will accept it?**

It doesn't. In Claude Managed Agents, `agents.create()` requires only two fields. `name` is a human-readable string of 1-256 characters. `model` is either a bare Claude model ID or an object that takes `id`, `speed`, `effort` and `inference_geo`. Everything else, `system` and `tools` included, is optional. A minimal call in TypeScript:

```ts
const agent = await client.beta.agents.create({
  name: "Coding Assistant",
  model: "claude-opus-5-6",
});
```

Use the string form when the model ID is all you need to say. Switch to the object form when you also want to set speed, effort or inference geography for the agent.